Research projects seldom follow a straight line, so the people running them have to correct course often. Doing that well means shifting smoothly between carrying out the work (called Level 1, execution) and thinking critically about it (called Level 2, strategic evaluation). Anthropic's bio-research plugin, found in the anthropics/knowledge-work-plugins repository on GitHub, teaches this ability as Skill 5 of its scientific-problem-selection skill, under the title Decision Tree Navigation and the nickname "The Altitude Dance".